After a load test, a language-learning app left extra replicas running on the stack that links Claude to its lesson library. A fresh pod now can't connect, and its log contains `relay reports this tunnel at capacity`.

The Claude Enterprise MCP tunnel has reached its limit, so the new tunnel client was refused and is waiting. The fix is to make room: stop a tunnel client that isn't needed, and stay below the limit set by the tunnel maximums.

This team installed with Helm, so it can lower `gateway.replicaCount` and apply the change. Staying below the limit is the target.

A Helm install that has to run at the limit changes its rollout strategy. For a research preview tunnel, such as one whose page in claude.ai shows a **Beta** badge, these instructions apply only on release 3.0.0 or later.